GetSearchablePDF is a Claude marketplace connector that converts scanned PDFs into searchable PDFs, and its listing makes two statements about how files are handled. First, the files a user uploads and the searchable versions made from them are deleted after 60 minutes. Second, according to the same listing, neither the uploads nor their searchable versions are ever used for training.